**My Zoom WebSocket is connected but nothing arrives. I've done a fair number of integrations, and I assume silence like this must mean an expired token. Right?**

An expired token is not among the causes given for this symptom. The WebSockets troubleshooting guide in the partner-built Zoom plugin for Claude lists token expiry under disconnects and reconnect loops, and names two different common causes for receiving no events.

One is a topic mismatch: the event topics you subscribed to don't match what you're testing, so the action you perform isn't one the subscription covers. The other is that the app or subscription is not enabled, or is not deployed as your account settings require. Look at those two when a Zoom WebSockets event subscription stays quiet.